**Highlighting a chart inside a report**

To draw a box around a chart on page 3 of a report, code must know the pixel dimensions that Claude's coordinates refer to. Rendering the page to an image yourself and sending that image to the Claude API gives a known size to convert from. Sending the file as a PDF does not: its pages become images on the server, at sizes outside your control, and returned positions have no reliable mapping back. PDF input is therefore the wrong form for coordinate work.